Before closing a deal with a supplier, the owner of a small bakery wonders whether putting a picture of his signature on the contract PDF counts as a legally binding electronic signature.

The PDF Viewer plugin, published in Anthropic's anthropics/knowledge-work-plugins repository on GitHub, addresses this in the disclaimer of its `/pdf-viewer:sign` command. The command places only an image of the signature on the page. In the disclaimer's words, it "is **not** a certified or cryptographic digital signature."

The limit follows from how the command works: it adds the signature as an image annotation, a picture laid onto the PDF. For the baker's purpose the disclaimer gives a direct instruction: "For legally binding e-signatures, use a dedicated signing service." He can use the plugin where a visual signature is all he wants, and a signing service for the binding one.